**`metadata` in Create a Vault**

`metadata` is an optional body parameter of the Create a Vault endpoint (`POST /v1/vaults`) in the Claude API's Managed Agents beta. It attaches arbitrary key-value pairs with string values to the vault, the resource that stores credentials for agents during sessions. Three limits apply: at most 16 pairs, keys of up to 64 characters, and values of up to 512 characters.

```json
{
  "display_name": "Example vault",
  "metadata": {
    "environment": "production"
  }
}
```